"Key not restricted to the organization" is one of two Compliance API errors that an older key can hit in a linked Claude Console organization (one under a Claude Enterprise parent) with Enterprise Frontier Safeguards (EFS). The other is "Insufficient scope: Activity Feed". To read the organization's activity, create a new Console Admin API key after the EFS and Enterprise Data Controls terms are accepted. That key is restricted to its own organization and cannot read the others under the parent.